The developer of a tabletop-campaign assistant on Claude Fable 5.1 lets players edit past scenes. She wrote her own diffing code to guess when an edit would spoil the thinking blocks (the model's earlier reasoning) that she sends back, and the guesses are unreliable.

The Claude API can report and handle this itself. On September 1, 2026, the `thinking-binding-controls-2026-08-01` beta header was described as giving two controls over replayed thinking blocks. First, responses include an `input_transformations` field that reports dropped blocks. Second, `prefix_mismatch_behavior` chooses what happens to a block that fails the check that nothing before it changed in `system`, `tools`, or earlier messages: reject it or drop it.

For a game in which edits are normal, she can send the header, choose to drop failing blocks, and log `input_transformations` in place of the diffing code.